In a Claude Code cloud scheduled task, the plan contained in the result of `ExitPlanMode` cannot be swapped out by one kind of hook from the user's own settings. That ability was taken away on November 12, 2026, with the release of version 2.1.323. The hook type affected by the restriction is `PostToolUse`.